Two pieces of text about an attached memory store end up in the agent's system prompt during a Managed Agents session in the beta Claude API. One is the store's own description, which comes back as an empty string for a store without one; it is the `description` field. The other tells the agent how to use the store in this particular attachment, can run to at most 4096 characters, and lands in the prompt's memory section; that is the `instructions` field.